A list value for `fallbacks` defines an ordered chain in server-side fallback, the Claude API beta that retries requests refused by a safety classifier. The list holds 1 to 3 entries, and any other count is a 400 error. Entries run in the order written, and each gets one attempt before the next entry runs. Every entry has to be one of the requested model's permitted fallback models. It must also be distinct from the requested model and from the other entries once aliases resolve.